**Labeling arrows for a design review of a Claude Platform MCP tunnel. I pointed them all from our network toward Anthropic, since it's outbound-only. Correct?**

Only for the connection. Two directions are at work, and they are opposite. The connection starts on your side: cloudflared, the tunnel connector, dials out to the tunnel edge (Cloudflare's edge servers), and that connection stays open. MCP requests then travel the other way over it, from Anthropic toward your network, passing through cloudflared to the proxy and on to your MCP server.

"Outbound-only" describes who opens the connection. It says nothing about the requests carried over it. Point the connection arrow outward and the request arrow inward. MCP tunnels on Claude Platform are currently in research preview.